A quick experiment earlier in the day left a token exported in the terminal of an engineer working on a choir's sheet-music finder. Later he sets `ANTHROPIC_PROFILE` and runs Terraform, and the run behaves as if the profile had never been chosen. No message explains it.

With the beta `anthropics/anthropic` Terraform provider on the Claude API, an exported `ANTHROPIC_API_KEY` or `ANTHROPIC_AUTH_TOKEN` silently takes priority over every profile. That covers the active `ant` CLI profile as well as one selected through `ANTHROPIC_PROFILE`. He can clear both variables:

```bash
unset ANTHROPIC_API_KEY ANTHROPIC_AUTH_TOKEN
```

The exception is a provider block that sets `profile` itself; the exported variables don't beat that one:

```hcl
provider "anthropic" {
  organization_id = var.organization_id
  profile         = "default"
}
```

The Terraform provider docs give the full credential lookup order.